**Onboarding a customer who has no profile yet**

Example Customer Inc. is about to link its Claude organization through Linked billing, a Claude Platform OAuth beta feature, and your system calls it `cust_2abc3def`. Before sending anyone to approve, you need a record in your own organization that represents this customer, one per Claude organization that links. If such a record exists, reuse it. Otherwise, put your ID in `reference_id` and call `client.user_profiles.create` in the Anthropic Python SDK:

```python
import anthropic

client = anthropic.Anthropic()
profile = client.user_profiles.create(
    name="Example Customer Inc.",
    external_user_details={"reference_id": "cust_2abc3def"},
)
print(profile.id)
```